Three misconceptions inform a differentiated math lesson under the `k12-lesson-differentiation` skill (anthropics/k12-teacher-skills). Each is reduced to two parts, the student behavior and the teacher move, and Claude is told to reword them instead of copying. The 3 chosen are the most relevant ones the Learning Commons Knowledge Graph returns, and an empty result means Claude drafts 3 from its training knowledge. The lookup takes the resolved standard's identifier, `caseIdentifierUUID`:

```
find_misconceptions_for_standard(caseIdentifierUUID, subject="Mathematics")
```